**My `report.html` from hill-climbing points to trace files, while a colleague's shows transcripts. Did something go wrong with mine?**

Nothing went wrong; the two of you most likely used different builders. When `/claude-api hillclimb` finishes tuning a Claude-powered app against an eval, `report.html` is regenerated one last time with either the full builder or the lite builder. The full viewer gives you transcripts, and the lite version gives you trace files. Either way, `report.html` is the artifact to open for per-case detail. The final regeneration follows the last rewrite of `narrative.md`, which holds the status table and the executive summary.